Before her first attempt at generating quiz questions, a geography teacher drafted two pages of instructions, assuming that more detail would guarantee a good result. The output disappointed her, and she couldn't tell which part was to blame.

Anthropic's guide "Best practices for prompt engineering for 2026" recommends the reverse order: "Start simple and add complexity only when needed. Test each addition to see if it actually improves results." It gives two reasons among its list of common mistakes. Longer, more complex prompts are not always better, and the first prompt rarely works perfectly, so testing and refining are expected.

For the teacher, this means beginning with a short, clear request for questions on one unit. If the format wanders, she adds a sample question and runs the prompt again. She keeps that addition only if the questions improve, then tests the next one the same way.